The finance lead at a small software company is preparing a forecast. The engineers want to move from Claude Fable 5.1 to its successor, and he needs to know whether the bill goes up or down.

At the same usage, it goes down. Claude Fable 5.2 costs $8 per million input tokens and $40 per million output tokens, where input tokens are the units of text sent to the model and output tokens are the units it generates. Claude Fable 5.1 costs $10 and $50 for the same amounts, so Fable 5.2 is 20% cheaper on both. For a month with 10 million input tokens and 2 million output tokens, Fable 5.1 comes to $100 plus $100, or $200. Fable 5.2 comes to $80 plus $80, or $160.